"Mythos" and "mythos 5.2" both refer to Claude Mythos 5.2, which the Claude API addresses as `claude-mythos-5-2`. The model is open to verified organizations only. A developer whose organization is not verified should not put this ID in code, and should use Claude Fable 5.2, model ID `claude-fable-5-2`, in its place.